Claude for Government, Anthropic's platform for federal and state agencies, lets Claude work directly with files on the desktop. Agency staff can use skills, plugins and projects for memo creation, reviews of RFPs (requests for proposals), casework and other tasks. The platform also covers software work: with Claude Code, public sector teams can build and modernize the software systems that underpin public services.